Compliance API deletes on Claude Platform are permanent. For that reason, a 404 whose message names the resource or its type, returned for an ID that was known earlier, usually means that the content has been removed. A Compliance API delete call or a retention policy can be responsible. Files and artifacts have one more possible cause: a user may have deleted the related chat in claude.ai.